A junior engineer at a study-group app has a usage tracker working on his laptop, copied from a sample, and his lead asks how it remembers who is in which call and whether it can ship unchanged.

The webhook sample in the Zoom plugin's minutes-calculation guide (`anthropics/knowledge-work-plugins`) uses nested JavaScript Maps. Active Zoom Video SDK sessions are keyed by session id, and each session holds its own participants Map keyed by `participant_id`, with join and leave times:

```javascript
// In-memory storage (use database in production)
const activeSessions = new Map();
const usageRecords = [];

activeSessions.set(object.id, {
  sessionId: object.id,
  sessionName: object.session_name,
  startTime: new Date(object.start_time),
  participants: new Map()
});

session.participants.set(object.participant.participant_id, {
  name: object.participant.user_name,
  joinTime: new Date(object.participant.join_time),
  leaveTime: null
});
```

Here `object` comes from the webhook payload, and `leaveTime` stays `null` until a leave event fills it in. The storage is in memory, and the guide's own comment says to use a database in production, so he needs to replace that part before shipping.